Getting a "different answer every time" from data questions is the problem that one commerce plugin for Claude says it removes. The stated fix is that each query, without exception, is run with the brand's own business definitions, exclusions and attribution logic (its rules for crediting results) applied. This is Polar's claim about Polar Analytics, made in the plugin's listing in the Claude marketplace.